# `sip_connected_audio:read:settings` and `sip_connected_audio:update:settings`

`sip_connected_audio:read:settings` is the granular OAuth scope for the Zoom endpoint "Get SIP trunk configuration", and `sip_connected_audio:update:settings` is the scope for "Assign SIP trunk configuration". Both pairings appear in the SIP Connected Audio table of `granular-scopes.md`, a reference in the partner-built Zoom plugin for Claude within anthropics/knowledge-work-plugins. Each scope is listed in an `:admin` and a `:master` form.

```
sip_connected_audio:read:settings:admin
sip_connected_audio:read:settings:master
sip_connected_audio:update:settings:admin
sip_connected_audio:update:settings:master
```